Priya maintains an internal Node dashboard built on Claude Platform user profiles. She has been given the ID of a list that sits beside those profiles, and she also wants to see which other lists of that kind exist. So far she has been pasting URLs together by hand.

The Anthropic TypeScript SDK covers this with its beta eligibility list methods, grouped under `client.beta.userProfiles.eligibilityLists`. Calling `list({ ...params })` sends GET /v1/user_profiles/eligibility_lists and gives back a `BetaEligibilityListsPageCursor`. Calling `retrieve(eligibilityListID, { ...params })` sends GET /v1/user_profiles/eligibility_lists/{eligibility_list_id} and gives back one `BetaEligibilityList`. The ID that `retrieve` takes first belongs to the list, not to a user profile.

```ts
// client: the SDK client; params: each call's request parameters
const lists = await client.beta.userProfiles.eligibilityLists.list({ ...params });
const one = await client.beta.userProfiles.eligibilityLists.retrieve(eligibilityListID, { ...params });
```